`filePolicy` is an option of the Anthropic TypeScript SDK's beta browser toolset (`browser_toolset_20260801`) that takes a `BetaFilePolicy`, for example `BetaNodeFilePolicy`. The SDK runs it on `file_upload` before the call reaches your driver, and an exception from the policy refuses the call. Leaving the option unset has two effects: uploads are refused, and download paths stay hidden.